**Q: Isn't Claude's reasoning hidden? I'd love to read how Opus 5 reached its answer.**

It isn't hidden. The reasoning from extended thinking, where Claude works step by step before answering, can be seen in the API response alongside the final text. On Claude Opus 5, thinking is adaptive and on by default, and you get the reasoning text back by adding `"display": "summarized"` to the `thinking` parameter. Here is a request in the Python SDK:

```python
import anthropic

client = anthropic.Anthropic()

response = client.messages.create(
    model="claude-opus-5",
    max_tokens=16000,
    thinking={"type": "adaptive", "display": "summarized"},
    messages=[{"role": "user", "content": "Compare these two options."}],
)
```

In the response, the reasoning appears in thinking blocks and the answer appears in a text block.